At a ten-person company that builds booking software, two people wrote down different answers to the same question. Sofia recorded one retry limit for the payment service, and Jamal recorded another. Their product manager asks which number the team's AI assistants will treat as current.

KoalaFix, a connector in the Claude marketplace that provides one shared memory for a software team, has a rule for this. When two people save different values, the one with more standing wins. If Sofia has more standing than Jamal, her value holds, and the reverse is true if he has more. When their standing is tied, neither value wins automatically. The tie opens a dispute, and a person has to settle it. KoalaFix's `settle` tool lists resolving a disagreement among its actions.